**Claude Code v2.1.339 and mounted Kubernetes volumes**

Claude Code v2.1.339 is the version from which a self-hosted runner seeds sessions from a Kubernetes ConfigMap or Secret mounted at or below its host config directory (`~/.claude` by default). After the update, sessions use the settings, rules, hooks and `env` in that volume, so review any such mount before moving to v2.1.339 or later. If a wrapper script or hook copies or links files from the volume into a session's `CLAUDE_CONFIG_DIR`, have it add only the files that are missing there. Self-hosted environments are a public beta on Team and Enterprise plans.